**Quick reference card: session threads availability and data handling**

A session thread is where one agent of a Claude Managed Agents multiagent session does its work. The table gathers the answers that are usually needed before the first request.

| Question | Answer |
| --- | --- |
| Is there a switch to enable threads? | No. They are always on in the Managed Agents API. |
| What is the release status? | Beta, for all models. |
| Which header is required? | `managed-agents-2026-04-01` |
| Which platforms offer it? | The Claude API, Amazon Bedrock, Claude Platform on AWS, and Claude Models on Google Cloud (Anthropic managed), each in beta. |
| Is it eligible for zero data retention (ZDR)? | No, apart from self-hosted Managed Agents under Legacy ZDR. |
| Is it eligible for HIPAA? | No, and this holds for every Managed Agents sub-feature. |
| Which endpoints does the data-handling status cover? | `/v1/agents`, `/v1/sessions` and `/v1/environments` |

"Always on" doesn't mean generally available. The beta header is still needed, because beta headers are how the platform opens experimental features and new model capabilities before they become part of the standard API. Choosing a different platform from the four listed doesn't change the status, since all of them offer the feature in beta.

On retention, sessions are stateful resources. A session's transcript stays in place until you delete it, so removing transcripts is a step that you take yourself.